A student's grade does not show whether they can examine who made a document, for what reason and in what circumstances. What matters is whether that routine has been explicitly taught, not which grade introduced it. Because contextualization and corroboration both depend on it, the routine, called sourcing, is one of the two default social studies prerequisites in the `k12-lesson-differentiation` skill from anthropics/k12-teacher-skills.